**Our platform team says Terraform-style automation should own everything, even the first admin grant. Possible on Claude Platform?**

*We'd like a fresh organization to go from zero to fully managed with no clicks.*

One step stays manual. For a CI job or other automation to call the Workload Identity Federation (WIF) endpoints of the Claude Admin API, it needs a federation rule with `oauth_scope: org:admin`, and a person must create that rule in the Claude Console. Anthropic treats organization-admin access for a workload as a deliberate human action, so automation cannot bootstrap it for itself. The rule has to target a service account whose `organization_role` is `admin`. Plan for this as a one-time task in each organization you run.